**Claude Code v2.1.281 and the policy verification message**

"Couldn't verify your organization's policy for remote control" is how Claude Code reports that it couldn't fetch the organization's policy and had no saved copy on the machine. Versions before v2.1.281 did not use that wording for this state. They showed `Remote Control is disabled by your organization's policy` instead. Remote Control is the feature that continues a local Claude Code session from claude.ai/code or the Claude mobile app.